Telling Claude that a custom `get_weather` function expects a place name takes three pieces of information. The arguments as a whole form an object (`"type": "object"`). The single argument, `location`, is a string explained as "City and state, e.g. San Francisco, CA", and it sits in the `properties` map. Because the function needs it, `location` also appears in the list `"required": ["location"]`. In a Claude API tool definition, all three pieces live inside `input_schema`.